Prompting an agent and answering its paused tool call travel the same route in Claude Managed Agents for Java, and the event stream can stay open for both. A client builds the event (a `BetaManagedAgentsUserMessageEventParams` for a prompt, a `BetaManagedAgentsUserToolConfirmationEventParams` for an allow or deny), adds it to an `EventSendParams` builder with `addEvent`, and passes the result with the session ID to the Anthropic Java SDK's beta method `events().send`.

```java
try (var stream = client.beta().sessions().events().streamStreaming(session.id())) {
    client.beta().sessions().events().send(session.id(), EventSendParams.builder()
        .addEvent(BetaManagedAgentsUserMessageEventParams.builder()
            .addTextContent("Review the auth module")
            .build())
        .build());
}
```